# Troubleshooting Claude Tag bug-fix threads

Claude Tag is Claude added to a channel as @Claude. The entries below cover situations that come up when a team uses it for bug reports with a connected repository.

**Claude does not have the code.**
Check whether any message in the thread names the repository. A thread begins with Claude holding no copy of your code, and the clone happens after you name the repository. Reply with the name.

**It is unclear what counts as done.**
The request probably lacked a stopping point. A complete request, sent as a reply in the bug report's thread, asks Claude to reproduce and fix the bug, says which repository, and says when to stop, for example once a draft pull request is open and CI passes. That last part is how Claude knows the fix is finished.

**The team repeats the same repository rules in each thread.**
Teach the conventions once. Claude Tag can follow a repository's conventions every time it works there, including where files go and what a pull request must include.

**Nobody remembers what Claude was told to do in this channel.**
Standing instructions are requests that keep applying after the message that set them. Ask Claude to list the channel's standing instructions. With the list in front of you, you can change one or stop it.

**You keep opening a pull request to check CI.**
Ask Claude to follow it. Claude can follow a pull request regardless of who opened it and will post every CI result to the thread. To be tagged for failures alone, tell it to tag you only when a check fails.